Two boxes are ticked on Bashir's checklist for a used-car dealership's sales assistant on the Claude API: he has read up on a vehicle-data company's hosted tools, and he holds the credentials for them. Now he is searching Anthropic's pages for one universal setup recipe to finish the job.

The last step comes from somewhere else. The vehicle-data company operates a remote MCP server, which gives remote access to its tools through the MCP protocol, and Claude Platform developers connect to such servers with the Anthropic MCP connector API. After reviewing the server's documentation and securing authentication credentials, the third and final step is to follow the connection instructions specific to that server, and the company providing the server supplies them. Bashir returns to the vehicle-data company's instructions and works through them, having confirmed that he trusts the server.